# Briefing: Zoom App Deauthorization

**Subject.** Deauthorization is what happens when a user removes a Zoom app. This briefing summarizes the guidance in the `zoom-oauth` skill, part of the partner-built Zoom plugin in the `anthropics/knowledge-work-plugins` repository.

**Trigger and destination.** On removal, Zoom sends a webhook, an HTTP notification of the event, to the app's Deauthorization Notification Endpoint URL. The event name is `app_deauthorized`.

**Who is affected.** Public apps receive the webhook. The skill states that private and dev apps do not.

**Message shape.** The top level holds `event`, `event_ts` and `payload`. Inside `payload` are five fields: `account_id`, `user_id`, `signature`, `deauthorization_time` and `client_id`. The skill's sample reads:

```json
{
  "event": "app_deauthorized",
  "event_ts": 1740439732278,
  "payload": {
    "account_id": "ACCOUNT_ID",
    "user_id": "USER_ID",
    "signature": "SIGNATURE",
    "deauthorization_time": "2019-06-17T13:52:28.632Z",
    "client_id": "CLIENT_ID"
  }
}
```

**Obligations.** The skill places two requirements on an app that receives this event:

- The app has to delete all associated user data after the event arrives.
- The app has to verify the webhook's signature, using the secret token.

**Deprecation to note.** Signature checks should rely on the secret token rather than the older verification token, which the skill records as deprecated in October 2023.